**Once a `clear_at` reminder has expired, I assume I should delete it from my history. Also, does a tool-results-only message count as the "next user message"?**

It counts, but don't delete the reminder. A system message with `clear_at: "next_user_message"` (beta header `mid-conversation-system-clear-at-2026-08-21`) is cleared by the Claude API at the next user message, even when that message holds only `tool_result` blocks. Clearing means Claude no longer reads it. The API does that work for you.

Your `messages` array must still contain every reminder, cleared or not. On models with preserved thinking, removing or rewording one makes the thinking after it invalid. The one exception is a reminder that holds something you must remove.